A minimal proof-of-concept sequence is how Claude is told to finish a Zoom MCP plan. Just before that, it is directed to flag three kinds of constraint: auth, scope and client capability. These two instructions are the fourth and fifth of five steps in /setup-zoom-mcp, a skill of the Zoom plugin found in Anthropic's knowledge-work-plugins repository on GitHub.